**If I adopt async tools on the Claude API, am I free to deliver each call's results in whichever message is convenient?**

Only partly. Async tools are an optional feature for slow custom tools, and with them one call can have more than one `tool_result` block. The ordinary rule for parallel tool use says that results for an assistant turn with several `tool_use` blocks share one user message. With async tools, that rule still binds each call's first `tool_result` block.

Say Claude requests `render_video` and `fetch_title` in one turn. The first `tool_result` for each goes into the same user message. If `render_video` is still running, its later blocks are sent in later messages. The freedom covers those follow-up blocks and nothing else.